A museum's audio-guide builder streams its Claude API responses, but the narration panel stays empty for a long time and then fills all at once. The narration is one large parameter of a `save_narration` tool.

That behavior is standard buffered tool streaming. It applies when a tool omits the optional `eager_input_streaming` field and the request doesn't send the `fine-grained-tool-streaming-2025-05-14` beta header. In this mode the API buffers each parameter value and validates it before streaming it back, so the client sees nothing of a large parameter until Claude has finished generating it.

To show narration as it is written, the developer sets `eager_input_streaming` to `true` on `save_narration`. This turns on fine-grained tool streaming for that tool. It also removes the buffering and validation, so the client has to cope with partial or invalid JSON.